**I'm designing a table to store Anthropic's compliance review notices. What fields does each one have?**

Each item returned by `GET /v1/compliance/review/notices` in the Claude API's beta Compliance API is a notice object with these fields:

- `type`: always `compliance_review_notice`.
- `id`: the notice's unique ID (`rvn_...`).
- `case_ids`: an array of the case IDs (`rvc_...`) that the notice is about.
- `created_at`: the date-time when Anthropic sent it.
- `kind`: an object saying what kind of notice it is.
- `message`: the text of the notice.
- `organization_id`: the UUID of the organization the notice is for.
- `respond_by`: the date-time by which Anthropic asks for an answer, or null.

Make the `respond_by` column nullable, and allow `case_ids` to be empty.